# Design note: controlling session scheduling in a Claude Code project

**Goal.** A team wants recurring automation to live outside individual Claude Code sessions. Session-scoped scheduled tasks are the prompts that `/loop` and the `CronCreate` tool schedule within a session.

**Switch.** One environment variable disables the scheduler entirely:

```text
CLAUDE_CODE_DISABLE_CRON=1
```

With it set, neither `CronCreate` nor `/loop` is available, and tasks scheduled earlier no longer fire.

**Leftover tasks.** When feature-flag fetching is off, a task that a developer asked to keep across sessions is written to the project's `.claude/scheduled_tasks.json` file. For as long as that file holds tasks, disabling the scheduler leaves `CronList` (list tasks) and `CronDelete` (cancel a task by ID) in place. Cleanup therefore still works in plain language:

```text
cancel the deploy check job
```

**Constraints for projects that keep the scheduler on.** Two rules govern the saved-task file, again with feature-flag fetching off:

- Claude Code returns an error when the `.claude` directory, or `scheduled_tasks.json` itself, is a symlink.
- Running a saved task in a different folder, such as a new worktree, means creating it again in that folder.

**Replacements.** Cron-driven jobs that must run unattended move to one of three places:

- Cloud scheduled tasks, which run in the cloud and start on a schedule, via API call, or on GitHub events.
- GitHub Actions, using a `schedule` trigger in CI.
- Desktop scheduled tasks, which run locally on a developer's machine.

**Trade-off.** Developers who set the variable give up quick in-session polling such as `/loop 5m check the deploy`.